**Q: I heard that setting a channel up again in claude.ai can replace its Claude Tag record. Does every channel carry that risk?**

No. In the Claude Tag API (beta, Claude Enterprise only), replacement changes a channel's `slch_` ID and can happen while read-only mode is off. It needs two conditions together. First, the channel was set up with no settings, for example by Claude's first use, by adding Claude in Slack, or by a request with no settings. Second, nobody has since stored a setting on it or attached a Claude Tag Bundle to it.

Two values don't count as stored: the model that a code channel starts with, and a reply mode that a person chose in Slack. The reply mode doesn't count even when a read returns it.